A conference organizer asks an agent to prepare speaker briefings for twelve tracks at once, one bulk job per track. Ten jobs show up in the admin panel, and two never appear, not even as failures.

The agent ran into a cap in Claude Managed Agents (beta). Dynamic workflow runs, the multi-thread jobs an agent starts for work with many pieces, have a limit of open runs, 10 by default. A start at that limit is refused with `error.type` set to `max_workflow_runs_error`.

The panel missed the refusals because it read only `workflow_run.status_ended` results. This error type appears only on the `workflow_run.error` event, and there `workflow_run_id` is `null`, since no run was created. The developer adds a handler for `workflow_run.error` that checks for `max_workflow_runs_error` and shows a notice for the session, not for a run, because no run id exists to attach it to.